**Which SSM keys does the reset target clear in the Long-Horizon Coding Agent Demo?**

Three of them. When you run `make reset` in Anthropic's Long-Horizon Coding Agent Demo, the archived repository `anthropics/riv2025-long-horizon-coding-agent-demo`, it clears these AWS SSM parameters:

```
/claude-code/current-issue
/claude-code/session-id
/claude-code/infra/deploy-state
```

Clearing them is the third of five steps in the reset. The same command also deletes the `agent-runtime` branch with all generated code, closes open `agent-building` issues, empties the screenshots and previews S3 buckets, and invalidates CloudFront caches, so `make reset` does far more than remove those three parameters.